Revised Sections is one of the four parts of the output defined by the brand-review skill in Anthropic's marketing plugin, published in the knowledge-work-plugins repository. For this part, the skill tells Claude to take the top 3-5 highest-severity issues and provide a before/after for them. Each before/after shows the original text and a suggested revision.